A firmware developer customized Claude Code with an extension that gave Claude a few extra tools. One morning those tools are missing, although he changed nothing on his machine. His administrator mentions that she approved a single local tool server for another team the day before.

The two events can be connected. To keep a local MCP server running while **Allow local MCP servers** is off, an administrator adds it to an `allowedMcpServers` list in the JSON on the Enterprise Admin Console's **Claude Code** page. While that JSON has `allowedMcpServers`, a developer's mod can't add tools in Claude Code.

If the developer's extension is a mod, the restriction lasts for as long as the list is present in the JSON. Administrators should check whether developers depend on tools from mods before they add the list.